**Q: I suspect venv activation gets lost between an agent's separate Bash calls, even though `cd` sticks. Does that match what others see when setting up tau2-bench?**

It does. The τ-bench setup guide in Anthropic's anthropics/cwc-workshops repository warns that in most harnesses the working directory is preserved between separate Bash tool calls, but `source .venv/bin/activate` does not carry across them. Running `pip install` or `tau2` without re-activating hits the system Python and fails confusingly. The guide gives two fixes. One is to chain every command with `&&` after activating:

```bash
source .venv/bin/activate && pip install -e .
```

The other is to call the venv binaries, `.venv/bin/pip` and `.venv/bin/tau2`, by absolute path.